The Pipedrive connector for Claude lists five key features for working with a CRM (customer relationship management system). It finds deals, contacts, organisations, activities and customer information. It creates and updates CRM records from natural language. It keeps deals, contacts and organisations up to date. It reviews pipeline progress, recent activities and customer interactions. Finally, it adds notes and schedules follow-up activities.